A paid iubenda plan is not a condition for handling a website's privacy compliance through Claude with iubenda's plugin, because the free plan is supported along with all the others. The wording in the Claude marketplace is "Works with every iubenda plan, including the free one." That statement belongs to the listing for "iubenda: Privacy policy & cookie banner".